**We're planning an MCP tunnel rollout on Claude Platform with Docker Compose. Can my laptop test use the same install as the cloud VM?**

Possibly not, since MCP tunnels (research preview) have two install paths. With programmatic access, a `setup` service authenticates through Workload Identity Federation and leaves the tunnel domain, token and certificates in `data/`. That path requires an OIDC identity provider on the host, such as a cloud VM metadata server or SPIFFE.

Without programmatic access, no `setup` service exists. You copy the token from the Claude Console, generate a CA and server certificate yourself, and register the CA by hand. Pick this manual path for local development and testing, or whenever **Set up programmatic access** wasn't turned on for the tunnel.